**Reading practice from sites named in Cyrillic**

Learners of Bulgarian get daily reading practice from an app whose agent pulls articles from chosen sites. Some site names are written in Cyrillic letters, and the teacher's list also has entries ending in a slash. Which ones will be accepted?

For `web_search` and `web_fetch` in Claude Managed Agents (beta header `managed-agents-2026-04-01`), each item in `allowed_domains` or `blocked_domains` must be a registrable domain name, such as `example.co.uk`, or a subdomain of one. It is written as a plain hostname using ASCII letters, digits, hyphens, underscores and dots.

The slash is harmless: a single trailing `/` is ignored, so `example.com/` is read as `example.com`. The Cyrillic names are refused as written, because non-ASCII characters are not accepted. An internationalized domain name has to be converted to its Punycode form, which begins with `xn--`, before it goes into the list.